Claude in Chrome can spot receipts and payment confirmations while it scans a Gmail inbox, including ones from services the user may have forgotten about. This shows which subscriptions are being paid for and can reveal some that were never canceled. During an email cleanup, the user can add a follow-up such as: "While you're in there, can you find any recurring payment emails? I want to see which subscriptions I'm paying for and see if there are some I forgot to cancel."